Farida is the Primary Owner of a consulting firm's Claude Enterprise organization, which is winding down after a move to Claude Desktop on 3P (Claude Desktop with inference on a third-party provider). A colleague removed a dozen consultants last week, and she fears their conversations are now missing from any last copy she makes for the firm's records.

They aren't missing. A removed user's data is still included in the Primary Owner's exports. As part of the wind-down she runs a final organization export, which only the Primary Owner can do, along with an audit log export. The organization export's download link expires after 24 hours and may work only once, so she should download the file right away. Exports need to be finished before any shortening of the custom data retention period.